`stop_details.fallback_has_prefill_claim` decides whether a fallback credit retry should continue a refused Claude response on another model. Only the value `false` rules the continuation out. Some cloud platforms can omit the flag, and an omitted flag still means the continuation should be tried. The Python test is therefore an identity comparison:

```python
details = response.stop_details
if details.fallback_has_prefill_claim is not False:
    attempts.append(([*messages, continuation(response.content)], token))
```

In this snippet, `continuation` builds an `assistant` message from the partial response and `token` is the refusal's credit token. Fallback credit is a beta (header `fallback-credit-2026-07-01`).